Every weekend a market-research startup's only engineer patches the throwaway virtual machines where Claude's survey-analysis scripts are run. She built the setup so that generated code had somewhere isolated to execute, and she is tired of looking after it.

On the Claude API, the code execution tool is the choice when Claude must run code in a sandbox that the developer doesn't want to manage. It is a server-side tool, so she declares it in `tools` and the code runs in an Anthropic-hosted container. Nothing is executed on her side.

The container also includes built-in file and bash sub-tools. Claude can therefore work with files and run shell commands inside the sandbox as part of an analysis, without the startup writing its own handlers for those actions.